To tell clients that it offers prompt templates, and whether it will notify them when the set of available templates changes, a Model Context Protocol (MCP) server uses the capabilities in its `DiscoverResult`. Specification version 2026-07-28 makes this declaration mandatory for servers that support prompts. The entry is named `prompts`, and the flag within it that signals change notifications is `listChanged`. A server that will send those notifications declares:

```json
{"capabilities": {"prompts": {"listChanged": true}}}
```